# Openings and endings compared: anti-patterns in the cookbook-audit skill

When Claude audits a notebook from Anthropic's claude-cookbooks repository with the cookbook-audit skill, it flags anti-patterns, or recurring faults, in the introduction, the setup, the code presentation and the conclusion. Detailed good and bad examples for these come from `style_guide.md`. The first and last areas each have three named faults and one preferred alternative.

| | Introduction | Conclusion |
|---|---|---|
| First fault | Leading with machinery | Generic summaries |
| Sample wording | "We will build a research agent using the Claude SDK..." | "We've demonstrated how the SDK enables..." |
| Second fault | Feature dumps listing SDK methods or tool capabilities | Simply restating what the notebook did without guidance |
| Third fault | Vague learning objectives | Not mapping back to the stated learning objectives |
| Preferred | Problem-first framing with specific, actionable learning objectives | Actionable guidance on applying lessons to the user's specific context |

Learning objectives tie the two columns together. They are the statements of what a reader will be able to do after finishing the notebook. At the start, the risk is vagueness, and the skill's examples of vague objectives are "Learn about agents" and "Understand the API". At the end, the risk is never returning to the objectives.

The two sample sentences share a trait as well: both are about the SDK and what the authors do with it. The preferred versions turn toward the reader. An introduction should begin from the problem being solved, and a conclusion should offer direction in the manner of "Consider applying this to X... Next, try Y...".